**I happen to be logged in to a machine we added later to our Docker Compose MCP tunnel for Claude Enterprise. Can I grab the CA fingerprint right here?**

Switch to the first host. When a Docker Compose install has added hosts, the command that prints the fingerprint of the certificate authority (CA) runs on the first host, in the deployment directory:

```bash
sudo cat data/ca.crt | openssl x509 -noout -fingerprint -sha256 | cut -d= -f2 | tr -d : | tr A-F a-f
```

Compare the 64 hexadecimal characters with the CAs under **Certificates** on the tunnel's page. This applies on release 3.0.0 or later when the install doesn't use your own server certificate. With your own, fingerprint the `ca.crt` of the CA that signed the deployed `tls.crt`. On earlier releases, ask your Anthropic account team.